Ninety seconds is the execution time allowed for one cell in the Claude API's code execution tool. Claude can plan lengthy computations around that ceiling when the tool description spells it out, and a release on June 11, 2026 made that possible without any beta header. A developer whose workload includes slow cells, such as processing a large dataset, gets the disclosed limit by using the tool version `code_execution_20260521`.